Oskar gave a new Linux virtual machine an AWS instance role and assumed his developers could skip any login on it. They connect with SSH remote sessions in Claude Desktop on third-party (3P) 20.12914.0 or later, so Claude Code runs on that machine. The organization's credential kind is AWS sign-in (IAM Identity Center), which on a Linux or macOS host uses a sign-in kept on the host.

The instance role doesn't fill that gap. If the host has no AWS profile or Google credentials file that fits, Claude Code doesn't use the host's own instance role or service account. Each developer still prepares the host once in a terminal there. For IAM Identity Center, that means creating a profile for the configured account and role with AWS CLI 2.22 or later:

```bash
aws configure sso --use-device-code
```